A fix has sent a camping gear rental company's engineer to redo the initialization of its reservations assistant's connection. She has no valid credential for it, and a teammate suggests wiping the stored state first.

Two checks come before rerunning setup on a Claude Enterprise MCP tunnel. The first is the token. Setup needs one for some work, such as adding its certificate authority (CA) to the tunnel. If it needs a token and has none that is valid, she follows the procedure for running setup with a new token instead, which begins with an Owner creating one under **Setup tokens**.

The second is what to leave in place. The `mcp-tunnel` Secret stays on Helm and Argo CD, and `data/` stays on Docker Compose. Either can hold a CA that is already on the tunnel, and setup keeps that CA.